Every second, hundreds of agents ask Lena's inventory server whether anything has changed, even at night when nothing does. She has been emailing client authors and asking them to slow their timers.

If her server implements poll delivery from the Model Context Protocol (MCP) Events extension, specified in SEP-3415 (created 2026-10-05), she has a protocol-level control. Poll delivery uses `events/poll`, a request/response method, and `nextPollMs` lets the server control polling frequency dynamically. Lena can ask for slower polling during quiet hours and faster polling when stock is moving.

Clients SHOULD respect `nextPollMs`, so authors of polling clients should let it set their schedule in place of a fixed timer. Because this is a SHOULD and not a MUST, it may not be the only control in use: enterprise deployments may impose additional rate limits.